`external_storage_id` is a read-only string in the `external` block of both `safeguards_storage` and `transcripts_storage`, under `items.inference_data_privacy` in the Anthropic Terraform provider's `anthropic_beta_workspaces` data source. It holds the External Storage ID, which starts with `estrg_`. Through Claude Platform on AWS, storage whose `provider_config.type` is `aws` has its bucket ARN as its ID instead:

```
arn:<partition>:s3:::<bucket_name>
```

In this form, `<partition>` is the partition of the bucket's region.